To choose the seat tier (model access plus spend allowance) that people land on when joining a Claude for government organization, an owner opens a tier at **People > Tiers**, whether the organization or Anthropic manages it, and selects **New members start here**. Only one tier holds this role, since enabling it clears it elsewhere. Disabling it has a side effect when the tier has both a seat limit and a mapped group: provisioned users outside every mapped group may be moved to a different tier.